**Checking output from the Claude Small Business plugin**

Output from any skill in Claude's Small Business plugin (Pro, Max, Ultra, Team and Enterprise plans) should be checked against something already known before it is approved. For overdue-invoice reminders, pick a familiar customer and confirm that the draft matches the books, then scan the list for items that don't belong. An invoice known to be settled that shows as open is the cue to stop and sort out the mismatch before anything goes out.